The Skills Over MCP Working Group coordinates with three related Model Context Protocol (MCP) groups. With the Registry WG it works on skills discovery, distribution, and registry schema changes. With the Agents IG it covers skill activation and how agents consume server metadata. With the Progressive Disclosure WG it addresses progressive disclosure patterns.